The AI Fluency Index, Anthropic's February 2026 study of Claude.ai conversations, found less evaluation by users when Claude created artifacts such as code, documents or interactive tools, and it proposed three possible reasons. First, polished, functional-looking output may seem finished, so users treat it as finished. Second, artifact tasks may depend more on aesthetics or functionality than on factual precision, as with designing a UI versus writing a legal analysis. Third, users may evaluate outside the conversation by running code, testing an app elsewhere or sharing a draft with a colleague.